Incremental implementation with continuous validation is the execution phase in Anthropic's approach to COBOL modernization. Work proceeds one component at a time, and each step is validated. AI translates COBOL logic into modern languages, creates API wrappers around legacy components that stay in place, and builds the scaffolding to run old and new code side by side during the transition. A step either succeeds and gets validated, or fails and gets corrected while its scope is small. Anthropic says this means there are never massive changes in flight whose failure would require rolling back weeks of work.